**My terminal has `CLAUDE_CODE_DISABLE_EXPERIMENTAL_BETAS` set. I figured `ENABLE_TOOL_SEARCH=true` would bring MCP tool search back in Claude Code. Won't it?**

It won't. Anywhere other than the desktop app's Code tab, `CLAUDE_CODE_DISABLE_EXPERIMENTAL_BETAS` holds tool search off, so MCP tool definitions aren't deferred for on-demand loading. A value you give `ENABLE_TOOL_SEARCH` yourself doesn't win against it.

The route that can work goes through your organization. Starting with Claude Code v2.1.227, managed settings can leave tool search running while the variable is set. Whether that override applies to you depends on how you sign in and how you connect, so it isn't available in every setup.